Bypassing the cache for web fetch takes one field in the Anthropic Go SDK. The value is written with the SDK's `anthropic.Bool` helper, as `UseCache: anthropic.Bool(false)`. The struct that carries this setting is `WebFetchTool20260318Param`, which represents the Anthropic-defined web fetch tool; its `Name` and `Type` can stay at their zero values.

```go
webFetch := &anthropic.WebFetchTool20260318Param{UseCache: anthropic.Bool(false)}
```